In "Skip all permissions" mode, a script that Claude runs through `execute_office_js` in the Claude for M365 add-in is labeled `read` even if it edits the document. In "Ask before edits" or "Accept all edits" mode, a script that only reads is labeled `write`. The label follows the permission mode for `execute_office_js` and for the five other tools not held for approval before they start (the `deferred` tools). It is the `tool.read_write` attribute on the `agent.tool_execution` span, which Claude Enterprise and direct-provider deployments can route to their own OpenTelemetry collector.